# On-call runbook: overload reports from a service that streams Claude responses

Use this runbook when users report replies that stop partway through in a service that calls the Claude Messages API with `"stream": true`. Such a request returns server-sent events (SSE), each made of an event name and JSON data.

**1. Look for the failure inside the stream.** The API occasionally sends errors as events. At times of high usage, the stream might contain this:

```sse
event: error
data: {"type": "error", "error": {"type": "overloaded_error", "message": "Overloaded"}}
```

A request made without streaming would normally get HTTP 529 for the same condition, so treat the two as one kind of alert.

**2. Find out how the service connects.** A service that reads the HTTP response directly finds the `error` event among the other SSE events, and its own parser has to act on it. A service built on an Anthropic SDK is different: the event is never handed to application code. The SDK ends the stream, and an error reaches whichever code was reading from it. Searching an SDK service's event log for `event: error` therefore finds nothing, and the place to check is the error handling around the read loop.

**3. Rule out harmless traffic.** Lines like the following are not failures:

```sse
event: ping
data: {"type": "ping"}
```

A stream may carry any number of pings, scattered anywhere in the response. One can even land after a `content_block_start` and before that block's first `content_block_delta`.

**4. Check for an unfamiliar event name.** Anthropic's versioning policy permits new event types. When the logs show a parser crashing on a name it doesn't know, the defect is in the parser, which should handle unknown event types gracefully.